**I'm building a small dashboard of "who did what" for our Claude setup on Google Cloud (the Anthropic managed one). How many feeds do I need to pull from?**

Two. For Claude Models on Google Cloud (Anthropic managed), the first feed is Cloud Audit Logs in your Google Cloud project, where entries appear under the `claude.googleapis.com` service. It sees only requests that pass through that service. Its Admin Activity logs show the moment someone opens the Claude Console, but whatever that person does next can be missing.

The second feed fills that gap. Turn on the Compliance API, then read its Activity Feed, which records changes made in the Claude Console. A dashboard built on Cloud Audit Logs alone could show a console visit without the settings change that followed it.